**Q: I assumed artifacts in Claude Desktop were all-or-nothing for admins. Can I separately control design systems, Claude inside artifacts, or connectors?**

Each of those has its own switch. Claude Desktop v19.9903.0 (2026-12-10) added three boolean MDM (device management) keys for artifacts. `artifactsDesignSystemsEnabled` allows design systems and was beta in that release; v19.28495.1 (2026-12-15) removed the beta label and left the default unchanged. `artifactsClaudeEnabled` allows Claude in artifacts, and `artifactsConnectorsEnabled` allows artifact connectors.

For JSON configuration through a local file or Bootstrap, the equivalents live under `artifacts`:

```json
{
  "artifacts": {
    "designSystems": {
      "enabled": "<boolean>"
    },
    "claudeEnabled": "<boolean>",
    "connectorsEnabled": "<boolean>"
  }
}
```

The design systems setting is nested one level deeper, at `artifacts.designSystems.enabled`.